`timeout=(5, 60)` in the Python `requests` library and `httpx.Timeout(120)` in `httpx` do not cap the total duration of a call. When you poll Claude Managed Agents events over raw HTTP, they act as per-chunk read timeouts that reset every time a byte arrives. Neither library has a total wall-clock timeout built in. A trickling response, such as heartbeats, a wedged chunked-encoding body or a misbehaving proxy, can keep the call blocked indefinitely.